A platform architect writing internal standards for browser automation wonders whether every team should let agents bundle several clicks into one call and consult a stronger model for planning.

Anthropic's May 13, 2026 article "Best practices for computer and browser use with Claude" did not go that far. It placed batch tools (`computer_batch` and `browser_batch`, which run a list of sub-actions in a single call) and the advisor tool (a beta that lets an executor model consult a higher-intelligence model) among experimental settings. These were techniques Anthropic had been testing in its implementations that showed promise but were not yet blanket recommendations.

Each one, Anthropic said, trades complexity or cost for a potential lift on specific kinds of workloads. It included them so developers could try them on their own workflows, and it expected this guidance to evolve quickly. The architect can therefore list both as options for teams to trial.